**Code review: recovery routing for message thread errors (Python)**

The function under review picks a recovery action from a parsed error body. The client uses message threads, a beta of the Claude Messages API (header `message-threads-2026-08-12`) where continue requests send only new messages plus `previous_message_id`. "Replay" means sending the full conversation in a new create request.

```python
def recovery(body):
    details = body["error"]["details"]
    code = details["error_code"]
    if code == "thread_unsupported_request":
        if "cache_control" in details["unsupported"]:
            return "reduce_breakpoints"
        raise RuntimeError("unknown reason")
    return "retry_same_request"
```

**Line 3.** Some 400 responses to requests with `thread` have no `error_code`, for instance a continue request that carries `system` or `tools` or has no `previous_message_id`. Read `details` and `error_code` defensively.

**Line 5.** `unsupported` isn't always present, so this lookup can fail. The `cache_control` branch is right: that value means more than 4 breakpoints.

**Line 7.** The other documented values are `context_management`, `fallbacks`, `hipaa` and `inference_hooks`, and the API may add more. For an unfamiliar value, send the full conversation without `thread` instead of raising. Also expect a second rejection after a fix, since an error names only one condition even when several apply.

**Line 8.** Resending unchanged is the wrong default:

- `thread_already_continued` (400): an `id` can be continued once, so use the thread's latest response `id`, or replay if that response was never received.
- `thread_continue_in_flight` (400): another continue from this `id`, typically our earlier attempt, is still running. Let it finish and use its response `id`, or replay.
- `thread_fingerprint_mismatch` (400): a fixed field no longer matches the value stored with the thread. The message names the fields. Restore them, or open a new thread to change one.